**A 70-character skill name loses its last six characters**

Suppose a top-level `SKILL.md` declares `mcpServers` in its frontmatter and has a 70-character `name` and a 600-character `description`, and `plugin.json` sets neither a display name nor a description. After the upload to the Plugins API for Claude Enterprise, the manifest's description holds the first 500 characters. The name is cut to its first 64 and stored as `displayName`. Had `plugin.json` set those fields, its values would have been used.